**How does `TryPickText` fit into reading a response?**

*I spotted `TryPickText` while reading a coworker's Anthropic C# SDK code and can't tell what it's called on, or where the actual string ends up.*

You call it on each content block. The message that `client.Messages.Create` returns carries Claude's output as a series of blocks in `message.Content`, so the pattern is a loop with a check inside:

```csharp
var message = await client.Messages.Create(parameters);

foreach (var block in message.Content)
{
    if (block.TryPickText(out var textBlock))
    {
        Console.WriteLine(textBlock.Text);
    }
}
```

Here `parameters` is your `MessageCreateParams`. When the `if` succeeds, the `out` variable `textBlock` is the text block, and its `Text` property is what gets printed.